The switch to beta types in a Go batch job for Claude reaches all the way down to the individual conversation turns. A developer who has renamed the outer structs for `client.Beta.Messages.Batches`, the service for Message Batches (asynchronous Messages API requests) that need a beta feature, still has the messages to convert. Inside `BetaMessageBatchNewParamsRequestParams`, each element of `Messages` is a `BetaMessageParam`.

```go
// Standard request
Messages: []anthropic.MessageParam{ /* ... */ },

// Beta request
Messages: []anthropic.BetaMessageParam{ /* ... */ },
```